Maintaining a large monorepo, a platform engineer has one agent do everything: search the logs, read dozens of files, then write the fix. The search phase alone fills the conversation with output that is never needed again.

Subagents in the Claude Agent SDK fit this case. A subagent handles a subtask and returns only its final response, so the main agent's context grows by a summary and not by the subtask's transcript. She can hand the log search to a subagent and let the main agent work from the findings.

She should also limit what each subagent carries, because every tool definition takes context space. The `tools` field on `AgentDefinition` scopes a subagent to the minimum set it needs, so a subagent that only reads files is not given tools it will never call.